**`ExitPlanMode` hooks in Claude Code: skipping approval and reading the plan**

`ExitPlanMode`, the Claude Code tool that asks for approval of a plan before Claude leaves plan mode, can be handled on either side of the call. A `PreToolUse` hook skips the approval prompt by returning `permissionDecision: "allow"` and setting `updatedInput` to the tool input it received. A `PostToolUse` hook, which runs afterward, reads the plan content from `tool_response.plan` and the path from `tool_response.filePath`.

```json
{
  "hookSpecificOutput": {
    "hookEventName": "PreToolUse",
    "permissionDecision": "allow",
    "updatedInput": {
      "plan": "## Refactor auth\n1. Extract...",
      "planFilePath": "/Users/.../plans/refactor-auth.md"
    }
  }
}
```